**Crashed tool or rejected call: one way to report both**

A tool loop built on the Claude Messages API can fail at two points. Your validation may reject Claude's call before anything runs, as when `get_weather` arrives without its required `location`. Or the call is fine and the client tool throws an error while it runs, as when the weather service is down. Both failures go back to Claude the same way, in a `tool_result` block that states the error and includes `"is_error": true`.